**I'm going through marketplace listings and noting which tools each one exposes before I add anything. What does Scite give Claude to call?**

Under its Tools heading, the Scite listing in the Claude marketplace names a single tool, `search_literature`. The identifier is written in lowercase with an underscore between the two words, and no other tool appears on that list. For your notes, Scite is the listing at claude.com/marketplace/plugins/scite, which says it delivers answers grounded in peer-reviewed research that users can verify, and its tool entry is just that one name: `search_literature`.